**I've written several Agent Skills and I'm deciding where to add a script-checked plan file. Any rule of thumb?**

Four kinds of work call for it: batch operations, destructive changes, complex validation rules, and high-stakes operations. The technique is the plan-validate-execute pattern, also described as creating verifiable intermediate outputs. Claude writes a structured plan, a script validates it, and then the plan is executed. Go through your Skills and ask whether each task changes many items at once, makes destructive changes, has to satisfy intricate rules, or carries high stakes. Updating 50 PDF form fields from a spreadsheet is a batch case, and there a validated `changes.json` file sits between analysis and execution.